A developer building a recipe-planning app starts agent sessions for three purposes: everyday traffic, a careful rollout, and one-off experiments. She assumes each purpose needs its own copy of the agent. Claude Managed Agents (beta, header `managed-agents-2026-04-01`) handles all three with one agent, because the `agent` parameter of a session create call accepts three forms. A session is an agent instance within an environment, and agents are versioned resources.

An ID string runs the latest agent version. An object with `type: "agent"` pins one version. An object with `type: "agent_with_overrides"` changes parts of the configuration for that single session. In the Python SDK:

```python
latest = agent.id
pinned = {"type": "agent", "id": agent.id, "version": 1}
overridden = {
    "type": "agent_with_overrides",
    "id": agent.id,
    "model": {"id": "claude-sonnet-5-6"},
}

session = client.beta.sessions.create(
    agent=pinned,
    environment_id=environment.id,
)
```

Passing `latest` or `overridden` in place of `pinned` selects the other behaviors.